**Q: I review my team's Claude Code slash commands and want a checklist. What does Anthropic consider good practice?**

Anthropic's command-development skill, in the plugin-dev toolkit, summarizes seven best practices:

1. **Single responsibility**: one command, one clear purpose.
2. **Clear descriptions**: make the command discoverable in `/help`.
3. **Document arguments**: always use `argument-hint`.
4. **Minimal tools**: use the most restrictive `allowed-tools`.
5. **Test thoroughly**: verify that all features work.
6. **Add comments**: explain complex logic.
7. **Handle errors**: consider missing arguments or files.

Both `argument-hint` and `allowed-tools` are fields in the command's YAML frontmatter. The first documents expected arguments, for example `[environment] [version]`, and the second restricts tool access, for example `Bash(git:*)`.